Searching content from inside Claude, instead of digging through a workspace, is one of the uses that the Claude marketplace listing claims for a plugin. The same listing describes turning rough notes into polished, shareable write-ups, updating existing tables and charts while staying in the conversation, and making new docs and tables from simple descriptions. The plugin credited with these four uses is Superhuman Docs.